**Get Token Usage By Dimension: top-level response fields**

Get Token Usage By Dimension (`GET /v1/organizations/analytics/usage`, a beta Claude API endpoint) answers a successful request with a JSON object of four fields. `data` is the array of usage rows. `data_refreshed_at` is the timestamp of the export that served the response, and data beyond it is incomplete. `has_more` tells whether another page exists, and `next_page` is the cursor for fetching it. In this abbreviated example the rows are omitted:

```json
{
  "data": [],
  "data_refreshed_at": "2026-10-01T04:02:11Z",
  "has_more": true,
  "next_page": "next_page"
}
```